A Claude Enterprise audit log has nine columns. `created_at` is a datetime for when the log was written, and `event` is an `AuditEventType` naming the type of event. Three columns have the type `dict[str, Any]`: `actor_info` describes the actor if available, `event_info` holds other information relevant to the event type, and `entity_info` describes the affected entity if relevant. The last four, `ip_address`, `device_id`, `user_agent` and `client_platform`, are typed `str | None` and are filled if available.